**We keep all our candidates in an applicant tracking system. If I hook it up to Anthropic's HR plugin, does Claude only read from it, or does it do more?**

It is told to do more than read. When an ATS (applicant tracking system) is connected, the `recruiting-pipeline` skill in the human-resources plugin from Anthropic's anthropics/knowledge-work-plugins repository instructs Claude to do three things: pull candidate data automatically, update statuses, and track pipeline metrics in real time. Those instructions are conditional on the ATS connection. The plugin's README says that the plugin also works standalone with your own input, and describes it as "supercharged" when you connect your HRIS, ATS and other tools.